Holding a UGC (user-generated-content) avatar edit to the look of the creator's photo, `@Image1`, takes anchoring language: "Preserve the existing photographic quality and color cast of @Image1", or "Match the lighting, grain, and casual phone-selfie quality of @Image1 exactly". Words that promise an upgrade should stay out, among them "8K", "sharp focus", "studio quality", "magazine cover quality", "perfect lighting", "high definition", "high-resolution", "professional photography" and "photo-realistic". Claude receives this guidance from the QuickDesign skill in the quickdesign plugin of anthropics/claude-plugins-community.